Whether the US is a party changes the plausible date for a federal civil notice of appeal. With the US as a party, the period is 60 days under FRAP 4(a)(1)(B). Otherwise the typical figure is about 30 days after entry of judgment under FRAP 4(a)(1)(A). A student's own calculation is checked against these windows, which are not computations, in the federal plausibility table of legal-clinic, Anthropic's plugin for law school clinics.